**Updating a cost spreadsheet. Our direct Claude API row has a factor for `inference_geo: "us"`. Different factor for the Claude Models on Google Cloud (Anthropic managed) row?**

Use the same one: 1.1x. The `inference_geo: "us"` setting asks for US-only inference, and on Claude Models on Google Cloud (Anthropic managed) it carries the identical 1.1x price multiplier that it has on the Claude API. In the spreadsheet, a request that sets it costs ten percent more than it otherwise would.

The match is for the multiplier only. Don't copy the first-party per-token prices into the new row on the strength of it; confirm the base prices for this platform separately, keeping in mind that billing runs through Google Cloud Marketplace. The setting is per request, so apply the factor to the traffic that actually sends it.